**Q: Is there some way to make Claude Sonnet 5.5 start without reasoning up front, and does it work at every effort level?**

There is, and it doesn't work at every level. Send this in the request:

```json
{"thinking": {"type": "between_tools"}}
```

That runs Claude Sonnet 5.5 without up-front thinking, and it is the lowest thinking setting the model has. An integration that currently runs with thinking off should move to it.

The restriction concerns effort, the main control for how much the model thinks. `between_tools` is accepted at `high` effort or below. Combine it with `xhigh` or `max` and the request returns a 400 error, so up-front thinking can't be turned off at those two levels.